Removing a file from a Claude Managed Agents memory store (public beta) is itself a recorded event. The store writes an immutable snapshot, a memory version, for each mutation, and that includes the start and end of a memory's life. When `memories.delete` runs, the resulting version has `operation` set to `"deleted"`. When `memories.create` adds a memory at a new path, the version shows `"created"`. In Python, printing the field reveals both:

```python
for v in client.beta.memory_stores.memory_versions.list(store.id):
    print(f"{v.id}: {v.operation}")
```